An engineering lead keeps losing track of two things with new developers: what they should have achieved after one, two and three months, and which system permissions anyone has actually asked for.

The `/onboarding` skill in Anthropic's HR plugin (anthropics/knowledge-work-plugins) reserves space for both in its output template. The 30-Day Goals section has three numbered slots, each marked `[Goal aligned to role]`. The 60-Day Goals and 90-Day Goals sections have two slots apiece, for seven goals in total. Permissions go in a table at the end of the plan:

```markdown
### Tools Access Needed
| Tool | Access Level | Requested |
|---|---|---|
| [Tool] | [Level] | [ ] |
```

Each row names a tool, states the access level needed and carries a checkbox showing whether access has been requested. An unticked box tells the lead which request is still outstanding.